When troubleshooting a Claude Code Remote Control server, the terminal process that phones and browsers connect to, choose the flag by the output you need. Detailed logs about connections and sessions come from `--verbose`. Debug logs saved to a file come from `--debug-file <path>`. Server debug logging, on Claude Code v2.1.282 or later, is enabled with `-d` or `--debug`; to narrow it to certain categories, attach the filter with an equals sign, as in `--debug=bridge:api,bridge:work`, because that is the only form a filter may take.

```bash
claude remote-control --verbose --debug-file <path>
```